**Brett Waikart on resume-driven hiring**

Brett Waikart, CEO of the recruiting company Skillfully, said in Anthropic's case study of the company: "Employers are frustrated by resume-driven hiring because applicants can use AI to rewrite their resumes en masse." Skillfully responded by developing interactive simulations, powered by Claude, in which candidates work through realistic workplace scenarios. The simulations move the employer's attention from what people claim they can do to the skills they can actually bring to the job.